Maya maintains a small mapping library, and her team keeps a written list of what reviewers should look for. She wants the reviews she runs on her own laptop to respect that list without pasting it in each time.

Claude Code, Anthropic's agentic coding tool, handles this through a file named REVIEW.md. Version 2.1.333 added REVIEW.md support to the `/code-review` command, so local reviews now follow that file. Two conditions decide which file counts: it is the REVIEW.md at the root of the repository, and it is the one on the repository's default branch.

Maya therefore puts her list in REVIEW.md at the top level, merges it into the default branch, and runs the command in Claude Code:

```
/code-review
```